**Gateway token plus API key: how, with one credential per client?**

*Our gateway wants a bearer token, and the Claude API behind it wants our key. Python SDK v2 and TypeScript SDK v1 refuse both as options. Are we stuck?*

No. On these SDKs for API version `2026-10-21`, make the token the client's credential and add the key as a default header.

```python
client = Anthropic(auth_token=token, default_headers={"X-Api-Key": key})
```

```typescript
const client = new Anthropic({
  authToken,
  defaultHeaders: { "X-Api-Key": apiKey }
});
```

The token travels in `Authorization`, and the key in `X-Api-Key`, which the Claude API still accepts. Configure the gateway to strip its `Authorization` header before passing the request on, because the Claude API expects each request to carry one credential.